**`/batch` in Claude Code**

```
/batch
```

`/batch` is a Claude Code skill that has Claude split one large change into 5 to 30 subagents. Subagents are delegated workers with their own context, and these ones are isolated in worktrees, meaning separate git checkouts. The skill is a packaged use of subagents and worktrees, so it doesn't count as a separate coordination style among Claude Code's parallel approaches.